`live-dashboard.md`, a shared file in the Claude for Manufacturing plugin, tells skills to call a dashboard "updated" only when the publish call returned a URL in that same run. An intended publish, an attempted publish or yesterday's update does not qualify. The reporting line names the dashboard and its URL:

> *Updated **Fairview: Operations Command Center** — `<url>`. Private to you until you share it.*

The file's reason is that a plant person who reads "updated" stops checking, so the word has to be true every time.